A research assistant at a housing nonprofit is producing a dozen figures for a report and wants fonts, sizes and gridlines to match without restyling each one.

The data-visualization skill in the `data` plugin of Anthropic's knowledge-work-plugins repository begins its Python patterns with a "Professional style setup". It imports the libraries, applies the `seaborn-v0_8-whitegrid` style and updates `plt.rcParams`: a (10, 6) figure at dpi 150, base font 11, bold size-14 axis titles, axis labels at 11, ticks and legend at 10, and figure titles at 16.

```python
import matplotlib.pyplot as plt
import matplotlib.ticker as mticker
import seaborn as sns
import pandas as pd
import numpy as np

plt.style.use('seaborn-v0_8-whitegrid')
plt.rcParams.update({
    'figure.figsize': (10, 6),
    'figure.dpi': 150,
    'font.size': 11,
    'axes.titlesize': 14,
    'axes.titleweight': 'bold',
    'axes.labelsize': 11,
    'xtick.labelsize': 10,
    'ytick.labelsize': 10,
    'legend.fontsize': 10,
    'figure.titlesize': 16,
})
```